**Q: Reviewing permissions for Claude's Microsoft 365 connector. What does Mail.ReadWrite unlock, and is anything it deletes recoverable?**

`Mail.ReadWrite` is required by three groups of Outlook write tools:

- Drafts: `outlook_create_draft`, `outlook_create_reply_draft`, `outlook_create_reply_all_draft`, `outlook_update_draft`, `outlook_delete_draft`
- Deletion and restoring: `outlook_trash_thread`, `outlook_untrash_thread`, `outlook_batch_delete_messages`
- Adding or removing categories on messages: `outlook_modify_labels` (one message), `outlook_modify_thread_labels` (a thread), `outlook_batch_modify_labels` (multiple messages)

Trashing a conversation, batch deleting messages, and deleting a draft all move the items to Deleted Items. A trashed conversation can be restored from Deleted Items with `outlook_untrash_thread`. Sending is separate: the tools that send or forward email require `Mail.Send`. These write tools are exposed when the organization enables write tools.